# Troubleshooting: no Claude for Government telemetry at the collector

**Symptom.** Your agency's OpenTelemetry collector receives nothing, or less than expected, from Claude for Government products, and no member has reported a problem.

**Why nobody noticed.** Claude Desktop carries on normally when the collector rejects its requests or cannot be reached, and it displays no error to members. A quiet help desk is therefore no evidence that the export works.

**Checks, on the admin portal's Config page and at the collector:**

- *The endpoint is blank.* **Telemetry endpoint** is empty by default, and an empty value means telemetry is off for all products. It expects a base address such as `https://otel-collector.example.gov:4318`, to which each product adds its own paths.
- *The settings exist only on the device.* Once a member has signed in and the app has loaded their configuration from Claude for Government, it uses only that configuration for telemetry. Locally set values have no effect.
- *The collector listens for gRPC only.* The products send OTLP over HTTP, not gRPC.
- *Members' networks cannot reach the collector.* Telemetry leaves each member's device directly, so the collector must be reachable from wherever those devices connect.
- *Data stopped after a header edit.* Saving **Telemetry headers** overwrites the whole saved set with what was just entered. An administrator who added one header and did not retype the Authorization header removed the credential. Enter every header again and save.
- *Only Claude for Microsoft 365 is missing.* That product has one more requirement: the collector must accept cross-origin requests from the agency's Claude for Government host.

**Narrowing it down.** Each telemetry record identifies the member, so the records that do arrive show whose devices are getting through.